The README of the as-tool example run in anthropics/single-agent-loop-kit concludes that two reps per task was too thin to decide on. In that run, made on 2026-10-09 with `KIT_MODEL=claude-opus-5`, deciding whether to keep `diagnostics` as a tool took 16 more conversations, spent on tasks t01 and t10. Those two tasks thus reached six reps on each variant, which the README says is still a small number.